The List Compliance Group Members response in the Claude API (`GET /v1/compliance/groups/{group_id}/members`) has three top-level fields. `data` is an array of objects, each describing a group member. `has_more` is a boolean that reports whether more records exist beyond the current result set. `next_page` is a string or null, and it holds the token for retrieving the next page.